On his MacBook, Arjun built a browser agent for a small online shop, and the captured images turn out to be twice as wide and tall as the window he thinks he is capturing. Anthropic's May 2026 guide to computer and browser use with Claude flags this as a common issue on macOS. Screenshots there are often captured with a device pixel ratio of 2, which can leave him with images at 2x the resolution of the screen coordinates. A window measuring 1440x900 in screen coordinates could arrive as a 2880x1800 image, which exceeds the API limits for both the Claude 4.6 family (1568 pixels, 1.15 megapixels) and Claude Opus 4.7 (2576 pixels, 3.75 megapixels). Arjun should check the real dimensions of each capture and downscale it before sending.